**`platform` (cma-sandboxes value)**

`platform` is the value in the `cma-sandboxes` Helm chart (anthropics/anthropic-cli, `sandboxes/kubernetes/chart`) that selects everything that differs between kinds of Kubernetes cluster. One such platform is `gke`. The logic that acts on the value is in `templates/_helpers.tpl`. For a starting point, the chart's `examples/` directory holds one worked values file for each platform.